Kwame has Claude Code run a formatter after every tool call, and he often types a new message while Claude is still working. He wants to know whether his formatter also runs for a call that completes just after he interrupts.

His formatter is a PostToolUse hook, one that runs after a tool call. Claude Code 2.1.319 (November 6, 2026) changed PostToolUse hooks to run on tool calls that finish after a new message interrupts the turn. In that case the hook has up to 10 seconds to finish.

On 2.1.319 or later, then, his hook covers those late-finishing calls. The time limit is what he has to plan for: he keeps the formatter quick enough to complete within 10 seconds, since that is all it is given after an interruption.